Deciding whether to write the tool-use loop for Claude yourself comes down to three questions. Must a human approve tool calls? Is custom logging required? Should a tool execute only when some condition holds? A yes to any of them points to the manual loop. Otherwise the SDK can take over tool execution, the request/response cycle, conversation state, error wrapping, and type safety with validation. The beta helper in Anthropic's SDKs that does this work is the tool runner.